Rule R8, titled "Scope and defaults," is one of eight differentiation rules in the math reference file of the `k12-lesson-differentiation` skill, in the GitHub repository anthropics/k12-teacher-skills. When a teacher has not specified the tier scope, R8 tells Claude to ask one combined question:

> "I'll differentiate this into below / at / above grade-level tiers — are those the right three? And any specific learner needs I should know about? If not, I'll apply UDL defaults (sentence stems and vocabulary support across all tiers)."

The single question covers both the tiers and any learner needs.